A school's timetable assistant has two sign-in failures on the board. Monday's token was hours old. Tuesday's was brand new and properly signed, and the Claude API refused it anyway.

Workload Identity Federation (WIF), which exchanges an identity provider's JWT for a short-lived Anthropic token, answers both with `401 authentication_error`. Monday's JWT had an `exp` (expiry) claim in the past, beyond the 30-second skew window. Confirm that the identity provider is projecting a fresh token and that the Anthropic SDK is rereading the token file. Tuesday's JWT passed verification, but its claims did not satisfy the federation rule's `match` block. Decode it and compare every claim with the rule: `subject_prefix` is case-sensitive, and `audience` needs an exact element match in `aud`.

```bash
jq -rR 'split(".")[1] | gsub("-";"+") | gsub("_";"/") | @base64d | fromjson' <<< "$JWT"
```